The `external_storage` prefix in Claude Platform organization webhooks (beta, Claude API) comes from External Storage, the Admin API's term for a bucket used as customer-owned storage. Two event types carry it. `external_storage.failed` fires when a bucket fails Anthropic's daily check, and `external_storage.recovered` fires when that bucket passes a check again after the failure event was sent. The check looks at buckets that a workspace uses for Sealed Safety Data and at buckets in the `draining` status. Neither event is a dependable monitor for a bucket that receives only Transcripts and Safety Cases.